**Does our own encryption key cover the plugin files, or only metadata?**

*Hey folks, I review plugin code before releases by pulling each version's files through the Plugins API. We're on Claude Enterprise with a customer-managed encryption key. I'd always thought the key only touched descriptions and such, so downloads would be independent of it.*

The files are covered too. When an organization uses a customer-managed encryption key, each plugin version's files are encrypted with it, along with five of the version's fields. Your review step calls this endpoint:

```
GET /v1/organizations/plugins/{plugin_id}/versions/{version}/content
```

While the key is unavailable, that archive download returns `400` with `cmek_key_disabled` or `cmek_key_network_blocked`, and a `503` is possible as well. Reads and lists normally still succeed, so you may see a version listed that you cannot download until the key is restored.